Claude Opus 4.8 (`claude-opus-4-8`) can produce up to 128K output tokens, according to the developer notes in Anthropic's changelog. Output tokens are the text the model generates. This limit is a different figure from the model's context window, which is 1M tokens by default on the Claude API, Amazon Bedrock and Google Cloud, and 200K tokens on Microsoft Foundry.